After an application reports that a slow custom tool is still running, Claude Opus 4.8 and newer models may tell the user "The tests are running." and then signal, within that same assistant message, that they are idle until a result comes. No special block type carries the signal. It is a normal tool call, for example `{ "type": "tool_use", "id": "toolu_02", "name": "wait", "input": {} }`, whose input here is an empty object. The call goes to the wait tool, which a Messages API request declares in `tools` to use async tools.